**WebSearch tool output in Claude Code**

WebSearch is a built-in Claude Code tool that runs a query against Anthropic's web search backend. What comes back is a set of result titles and URLs, and nothing more. The tool doesn't fetch the result pages themselves. When Claude wants to read a page that appeared among the results, it follows up with a separate built-in tool, WebFetch, which handles retrieving the page.